**Choosing the moment a conversation is summarized (Claude API, Anthropic TypeScript SDK)**

To decide for yourself when a long conversation gets condensed, send a request whose only job is to summarize it. Such a request never produces an answer to the conversation. Its result is a single block of type `compaction`, which replaces the messages that it covers. The request param that asks for this is `compaction`, and it is a beta feature: it needs `compact-2026-09-04`, which a TypeScript SDK tool runner takes as `betas: ['compact-2026-09-04']`.